**`text_editor_code_execution_tool_result`**

`text_editor_code_execution_tool_result` is the content block through which a Claude Messages API response reports the outcome of the `text_editor_code_execution` server tool. It includes a `tool_use_id` string and a `content` object. The object's `type` is one of four values: `text_editor_code_execution_tool_result_error`, `text_editor_code_execution_view_result`, `text_editor_code_execution_create_result`, or `text_editor_code_execution_str_replace_result`. Each type has its own set of fields.